**Is 0.12 hours or minutes?**

A run time of 0.12 makes sense whether it is measured in hours or in minutes, so magnitude cannot reveal the unit. For this reason Claude for Manufacturing instructs Claude to accept only two kinds of evidence in routing and operation actuals files: a header that states the unit, like `setup_hours` or `run_min_per_unit`, or a dedicated unit column. If neither is present, the row gets a flag and its unit is recorded as `undeclared`. The instruction belongs to the plugin's data-consolidate skill.